A freelance developer is building a browser-based tutoring app on Zoom's video platform. She can connect two people to a session, but she does not yet know how to put their camera pictures on the page, and she would rather not read the whole documentation tree to find out.

The Zoom plugin has a guide for this. It is a partner-built Claude plugin for planning, building and debugging Zoom integrations, kept at `partner-built/zoom-plugin` in Anthropic's `knowledge-work-plugins` GitHub repository. Its `video-sdk` skill includes `skills/video-sdk/web/examples/video-rendering.md`, which describes itself as a complete guide to rendering video with `attachVideo()` in the Zoom Video SDK for Web.

The guide covers showing her own camera, showing remote participants, catching people who were already on camera when she joined, choosing quality levels and enabling HD.